**Refund claims with suspiciously perfect damage**

An online ceramics shop refunds customers who send a photo of a broken item. Lately some cracked-vase pictures look staged by software, and Pavel wants to add a check: send each photo to Claude Opus 5.6 (`claude-opus-5-6`), ask whether it is fake, and deny the claim on a yes.

Claude's vision feature should not make that decision. Claude Opus 5.6 cannot determine whether an image is AI-generated, and if asked, it might give an incorrect answer. Relying on it to detect fake or synthetic images could reject honest customers and approve fabricated claims.

Pavel can still use the Messages API for image understanding: sending the photo as an `image` content block and asking which product appears and what damage is visible. A staff member reviews that description, and the question of authenticity is settled without depending on Claude's verdict.